**`spanBuilder(...)->startSpan()` around an SDK call**

`spanBuilder('summarize_issues')->startSpan()` starts an OpenTelemetry span that belongs to your PHP application and can wrap a call to the Anthropic PHP SDK. It is called on a tracer, obtained from `Globals::tracerProvider()->getTracer('my-service')` after importing `OpenTelemetry\API\Globals`. Starting the span is followed by `$span->activate()`, which makes it the active span and returns a scope; both steps come before the Claude API call.

```php
use OpenTelemetry\API\Globals;

$tracer = Globals::tracerProvider()->getTracer('my-service');
$span = $tracer->spanBuilder('summarize_issues')->startSpan();
$scope = $span->activate();
```